To find out whether a Zoom RTMS backend is alive and tracking the right number of active sessions, two `curl` calls against the service's base URL, held in `RTMS_BASE_URL`, are used:

```bash
curl -sS "$RTMS_BASE_URL/api/health"
curl -sS "$RTMS_BASE_URL/api/pipeline/status"
```

A passing run returns JSON describing a healthy service and shows the active pipeline correctly. These calls hit `GET /api/health` and `GET /api/pipeline/status`, and they come from the Quick Probe Checklist in the Zoom plugin's RTMS 5-Minute Preflight Runbook, in the anthropics/knowledge-work-plugins repository.